**Two waits, 24 hours: when a workflow stops waiting**

Two waits per run and a reset no more than 24 hours away are the bounds on how a Claude Code dynamic workflow (a script coordinating subagents) rides out a claude.ai usage limit. A third hit makes the agent fail, and so does a reset beyond 24 hours, which can happen with a weekly limit. After such failures, a relaunch requested from Claude once the limit has reset finishes the run. These bounds govern the usage-limit pause.